**Worked example: drafting a quote with Claude for Manufacturing**

Quotes are one of three document types that the Claude for Manufacturing plugin drafts, alongside quality reports and supplier requests. The plugin bundles 17 skills with four connectors, which are links to business systems, so that drafts come from the systems the company already runs. Anthropic's changelog entry for the plugin illustrates it with an estimator, the person who works out what a job should cost.

In Anthropic's example, the estimator can have Claude do three things:

1. **Read the request.** Claude reads what the customer has asked for.
2. **Compare costs.** Claude compares costs on similar jobs.
3. **Draft the quote.** Claude writes the draft.

One stage remains after the draft exists. Anthropic says the plugin's skills are built to end with a person's review before work reaches a customer or supplier. Applied to this example, the reading, cost comparison, and drafting go to Claude, and a person looks over the quote before the customer receives it. The same design covers work addressed to suppliers, such as a supplier request, since the review is meant to come before either kind of outside party sees the result.